Reconciling usage for a genealogy research assistant, a developer adds up the text that users saw and compares it with the tokens read from cache. The cache reads are consistently larger, and nothing on screen accounts for the gap.

Claude's earlier reasoning can explain it. With prompt caching on the Claude API, thinking blocks are cached as part of the content before a later breakpoint. When cached blocks are read, they count as input tokens, even though the developer doesn't see them again.

On a model that keeps thinking from all earlier turns, such as Claude Sonnet 5.6, each kept block counts at the length of the full thinking, even if its `thinking` text is empty. A usage estimate for the assistant needs to include that reasoning alongside the visible messages.